**Verification, AI review and human approval in Claude Code team practice**

Morgan Westlee Lunt, a PM on Claude Code, was announced as the speaker for an Anthropic webinar set for November 18, 2026, 12:00 to 1:00 PM PT, under the title "How the Claude Code team does code review." The announcement promised a walk through each layer of the review process, an account of where humans stay in the loop, and guidance for teams adopting the practices. Three of its listed topics concern how a code change gets checked.

The first topic applies before a pull request, the formal proposal to merge a change, has been opened. The session was to show how to verify work at that early point by two means: checks that Claude can run, and a fresh-context review of the diff. A diff is the record of what a change adds and removes.

The second topic is the tuning of AI code review. The announcement names two files for this purpose, CLAUDE.md and REVIEW.md, and gives two goals for the tuning: the reviewer's findings should stay accurate, and review rounds should converge.

The third topic is human approval, which the session was to treat as something that scales with risk. Approval is organized into tiers, and the announcement states that those tiers are "set by the change rather than the author." Under that rule, what a pull request alters determines its tier, and the identity of whoever wrote it does not.